Only the refunds agent at a ticket-resale site is supposed to issue refunds, yet the payments MCP server can't tell it apart from the seat-finder agent. As a stopgap, the developer has each agent state its own name in a tool argument, which any agent could fill in with a different name.

Agent tokens replace that stopgap. They are an optional feature found only in self-hosted Claude Managed Agents. The server sends a short-lived, signed token with an agent's MCP calls, so the receiver can verify which agent is calling. The payments MCP server can verify the token and then permit refunds for the refunds agent alone. On a self-hosted server, the server is its own token issuer: workload authorization grants that Anthropic signs aren't available, and having the server sign a token for each agent is the replacement.